**I used to read the MCP client-registration, mix-up, profiles and devx auth channels. What state are they in, and where do I ask about DPoP now?**

All four MCP Contributors Discord channels are archived read-only, and their topics moved to `#auth-ig`, the channel of the Model Context Protocol (MCP) Authorization Interest Group.

- `#auth-wg-profiles` (Client Credentials, Enterprise-Managed Authorization, DPoP and Workload Identity Federation extensions) was completed. Ask about DPoP in the `#auth-ig` DPoP thread. Workload Identity Federation also continues in an `#auth-ig` thread.
- `#auth-wg-client-registration` (Dynamic Client Registration, Client ID Metadata Documents, software statements, pre-registration) was completed.
- `#auth-wg-mixup-protection` (authorization-server mix-up and token-audience confusion mitigations) was completed.
- `#auth-wg-improve-devx` (best-practices guidance and tutorials beyond the normative spec) was dormant.

The last three continue as `#auth-ig` threads as needed.